Beatriz's scheduled Python job printed "Hit budget limit." and then crashed with a traceback. Another night it crashed without printing any result line.

Both outcomes follow from how the Claude Agent SDK reports failures. A single-shot `query()` call yields the error result and then raises in Python, or throws in TypeScript. The raise is intentional. Wrapping the message loop in a try block lets the script exit cleanly when a limit is hit:

```python
from claude_agent_sdk import query, ClaudeAgentOptions, ResultMessage

async def run_agent():
    try:
        async for message in query(
            prompt="Fix the failing tests",
            options=ClaudeAgentOptions(max_turns=30),
        ):
            if isinstance(message, ResultMessage):
                print(f"Stopped: {message.subtype}")
    except Exception as error:
        print(f"Session ended with an error: {error}")
```

After an error result, her result-handling code has already run by the time the exception arrives. Connection or process failures yield no result message at all, so the `except` block is the only place she sees them.